Reading or deleting a resource on Claude Managed Agents on Amazon Bedrock can halt with the resource left in Terraform state. The Anthropic provider does this when the Bedrock project is missing, or when the AWS account lacks Claude Managed Agents in the configured region. The fix is to check `workspace_id` and `aws_region` in the `platform = "bedrock"` block and run the command again, and `terraform state rm` is appropriate only if the resource is gone. The error text to recognize is `Cannot tell whether the resource exists`.